**Running a slow tool on Claude Platform without blocking: what is my loop responsible for?**

*My test suite takes minutes. I'd like Claude to keep working while it runs. If I write this against the Claude API, what does my code have to do?*

You want an async tool loop, which calls the Messages API directly on a model that supports async tools. It has four jobs. First, it runs the slow tool in the background. Second, it answers wait calls, which are Claude's calls to the `wait` tool. Third, it sends late results, meaning the final results of background calls that arrive after the call was first answered. Fourth, it ends every call that it stops. Quick tools can share the same loop and get their answers right away.